Some edits to a Claude conversation have no natural rewrite as pure additions; keep-tail or background compaction without the `compact-2026-09-04` beta is one example. On Claude API models with preserved thinking, such as Claude Haiku 5.5, such an edit invalidates later `thinking` blocks, and the outcome is a decision instead of a code change. The team writes down the measurement, what retaining the edit costs, and whether it picked `"error"` or `"drop_block"`. A preserved-thinking migration report files these causes as "measured and decided", so the next person does not reopen the question.